Too little time between meetings or chats to finish tasks was a complaint of 82% of leaders and 72% of employees, and 35% of leaders said that in-person meetings or email took up three or more hours of their day. These numbers, used in Anthropic's case study on Zoom to describe the time-management problems that came with remote work, are from a survey that Zoom commissioned from Morning Consult.